Claude offers two directions when a user digitizes a handwritten recipe. The first is a clean, typed version of the recipe. The second is a formatted card that preserves the vintage character of the original while making it readable. The user chooses by saying which one they want in the prompt that accompanies the uploaded photo or file of the recipe.